Old iMessages are not replayed to the assistant when Anthropic's iMessage plugin for Claude Code restarts. Inbound detection only picks up rows with a `ROWID` above a threshold, and that threshold starts at `MAX(ROWID)` each time the server boots. The plugin calls the threshold the watermark, and it checks the Messages database `chat.db` once per second with the condition `ROWID > watermark`.